"I need a lesson on comparing fractions," writes a first-year teacher, who has no idea which official label covers the topic.

When no code is provided, the `k12-lesson-plan-creation` skill (anthropics/k12-teacher-skills) has Claude start with a keyword search in the Learning Commons Knowledge Graph, provided its tools are available:

```
find_standard_statement(keywords=["<word or phrase>", "<word or phrase>", …], academicSubject="<subject>")
```

The `keywords` parameter is a list of topic words or phrases, and a standard matches if any one of them appears in its description. Claude picks the best-matching entry from the returned `standards` array. That entry's `code` can then seed a follow-up code search for related standards. Searching on its parent prefix, for example, pulls the whole family, because a code search matches a code and everything beneath it.